**When an app isn't set up for a request (Claude Platform OAuth, beta)**

A request can be refused because the OAuth app making it hasn't been set up for it. At the PAR (pushed authorization request) and token endpoints, that refusal leaves credentials intact: the authorization code isn't consumed, and the refresh token isn't revoked. At `https://auth.claude.com/v1/oauth/revoke`, the next step is reaching Anthropic support or your account team. The error code to match in each case is `unauthorized_client`.